"Who is on the editorial team in our wiki, and does Jane have an account?" asks Marguerite, managing editor at a trade magazine that keeps its style guides in Confluence Cloud.

Her developer turns to the v1 REST API, since v2 has no user endpoints yet. The confluence-api skill in Anthropic's claude-tag-plugins repository lists three relevant calls in its endpoint reference:

```
GET /rest/api/group
GET /rest/api/group/{groupId}/membersByGroupId
GET /rest/api/search/user
```

The first lists the groups. The second lists the members of one group, with that group's identifier in place of `{groupId}`. The third searches users and takes a parameter named `cql`, a query in CQL, Confluence's search syntax. To look for Jane, the developer sets `cql` to `user.fullname ~ "jane"`, where `~` is the contains or fuzzy operator. All three paths sit under the site's `/wiki` root.